`app.sendMessage` lets an MCP App's view (one rendered instance of the app's UI in Claude) pass a message to Claude, but the call alone doesn't make Claude act. The user's agreement is required. If the user hasn't already agreed to the app's messages, Claude does one of two things after it accepts the message: it asks the user to allow the message, or it puts the text in the user's message box, where the user can send it themselves.